Decisions made in long cross-functional threads can resurface in a later board cycle, so Anthropic's Alice Fong has Claude extract the conclusion and reasoning from them ahead of time. Documents she considers important get committed to project memory as well. Fong credits shared context for making all this work: Claude Cowork sees what she sees, including documents, local files, email and Slack, and Google Workspace and Slack connectors pull decisions and reasoning from across teams.